Someone who wants Claude to work on a website with them, reading pages, clicking, and moving through the site, needs the browser extension called Claude in Chrome. Paid subscribers can start such tasks from Claude Code, from Claude Cowork, or from Chrome's side panel. Acting directly on websites on a person's behalf carries risk. Anthropic's safety classifiers enhance the extension but do not remove that risk, so Anthropic asks users to review "Use Claude in Chrome safely" before they start.